Claude Opus 5.5 and Claude Sonnet 5.6 are the two starting models whose thinking and tool choice settings carry over to Claude Opus 5.6 in Messages API code. Both migrations require a check of the data retention requirement of Claude Opus 5.6. Each has one more task. From Claude Opus 5.5, check whether the code edits earlier turns of the conversation. From Claude Sonnet 5.6, replace any Sonnet model that the code names as an advisor or a fallback.